A museum network's IT developer counts weekly Claude sign-outs per member for a small usage report. In mid-November, volunteer curators who use personal email addresses stop appearing, while permanent staff still show up.

The cause is a change to the Compliance API Activity Feed on November 13, 2026. From then on, the feed recorded activities that belong to a member's account only when the member's email address was on a domain that the parent organization had verified. Those activities included sign-outs, account deletions, and sign-ins by email link or social login.

SSO sign-ins were an exception and were recorded as before. For the report, a missing sign-out from a volunteer on an unverified domain does not show that the person stopped using Claude, so the developer should label those rows as not recorded.